**Q: When an MCP server rejects a tool call in my Rust client, I just bubble the error up with `?` and abort the user's question. That's the idiomatic approach, isn't it?**

The Rust client in the Model Context Protocol (MCP) tutorial, version 2026-07-28, deliberately does otherwise. When rmcp's `session.call_tool` returns an error, the client sends the failure back to Claude as a failed `tool_result` and keeps the query going. There are two reasons: a rejected call is the model's mistake to correct, and every `tool_use` block still needs a matching `tool_result`.

```rust
let tool_result = match session.call_tool(params).await {
    Ok(result) => result,
    Err(error) => {
        final_text.push(format!("[{name} failed: {error}]"));
        tool_results.push(json!({
            "type": "tool_result",
            "tool_use_id": id,
            "content": format!("Tool call {name} failed: {error}"),
            "is_error": true,
        }));
        continue;
    }
};
```

`name` and `id` come from the `tool_use` block, and `continue` moves on to the next tool call.